Anthropic's `k12-lesson-differentiation` skill assigns a primary below-level scaffold to each of three writing tasks in its English language arts table. Argumentative or opinion writing is paired with a claim–reason–evidence frame. Narrative writing is paired with a story spine or structured story map. Informational or explanatory writing is paired with a web organizer that leads to a paragraph frame.